**A pairing session on a failed update**

Two engineers are looking at a credential in a Claude Tag Bundle through the Claude Tag API, a beta limited to Claude Enterprise organizations. A credential is a stored secret that Claude Tag applies to matching requests from Claude.

**Ines:** My script sent a new secret to `POST /credentials/{credential_id}` and got `400` with `credential_read_only`. The same script created this credential in the spring.

**Tomás:** What does a `GET` show for `read_only`?

**Ines:** It's `true` now.

**Tomás:** Then it has become read-only since you created it. A change that someone makes in claude.ai can do that to a credential added through the API, and afterward the API can't rotate its secret.

**Ines:** I could delete it and add a fresh one.

**Tomás:** The delete would fail with the same error. Reading is all the API allows on it. A person has to change or remove it in claude.ai.

**Ines:** At least it's harmless meanwhile, if Claude only has read access.

**Tomás:** The name doesn't mean that. It tells you what this API can modify, and it isn't a description of what Claude can do.

**Ines:** Then I want to know its reach. The Python SDK shows `path_prefixes` as `None`. Does it match every path?

**Tomás:** You can't tell from here. For a read-only credential the API returns `null` in that field every time, whatever paths are configured. Go shows `PathPrefixes` as `nil`, and Java shows `pathPrefixes` as `Optional.empty()`. Open it in claude.ai to see the real paths.